Linking a Zoom Meeting SDK application in Visual Studio calls for `sdk.lib` and `ws2_32.lib`, entered together with `%(AdditionalDependencies)` in the linker's Input → Additional Dependencies field. The linker also needs search paths: `$(SolutionDir)SDK\$(PlatformTarget)\lib` for the SDK, plus `C:\vcpkg\packages\jsoncpp_$(PlatformTarget)-windows\lib` and `C:\vcpkg\packages\curl_$(PlatformTarget)-windows\lib` for the two vcpkg packages, all placed in General → Additional Library Directories. This configuration is the one prescribed by the Meeting SDK Windows reference in the partner-built Zoom plugin for Claude.